**Q: I assumed every MCP SDK sent the same error for a missing resource, since the spec recommended one. Wasn't it already uniform before SEP-2164?**

No. When SEP-2164, the Model Context Protocol (MCP) proposal to standardize the resource-not-found error code, was created on 2026-01-28, just 5 of 10 SDKs returned the recommended `-32002`: C#, Rust, Java, Go and PHP. TypeScript sent `-32602`, Kotlin sent `-32603`, and Python sent `0`. Ruby left the handling to the server implementor, and Swift had no built-in handler. A client therefore had no single code it could trust to mean "this resource doesn't exist". Those figures describe the SDKs at the time of the proposal, which went on to standardize on `-32602` (Invalid Params).